# Decision guide: poll, push or webhook for a GitHub MCP server

MCP SEP-3415 (Events extension, created 2026-10-05, status Final; later protocol changes are in the current specification) illustrates its three delivery modes with a server that reports GitHub pull requests. The choice of mode never touches the upstream leg: GitHub notifies the MCP server in the same way in all three. The SDK behavior below comes from the SEP's non-normative guidance.

**Choose poll when a persistent connection is unwanted.** There is no subscribe call and no forward proxy. The client SDK sends `events/poll` repeatedly with the subscription inline. One background loop runs per subscription at the server's recommended interval, never faster than a configurable floor that defaults to 1000 ms. Events appear on the subscription's async iterator, so application code contains no polling logic.

**Choose push when a connection can stay open.** The client calls `events/stream`, the proxy and the keepalive calls drop out, and each event is a single `notifications/events/event`. Count the subscriptions first. Each one has its own stream, opened when it is added and cancelled when it is removed, and the SDK tells notifications apart by `_meta["io.modelcontextprotocol/subscriptionId"]`. On HTTP/1.1 every stream is a TCP connection, which is why SDKs SHOULD prefer HTTP/2 when many subscriptions are active.

**Choose webhook when an endpoint can receive POSTs.** The client registers it with `events/subscribe`, and the server stores the subscription. Memory with a TTL is enough for one process. A horizontally scaled server needs a shared store, so that the replica that receives GitHub's event can find subscriptions made on a different replica. Redis with key TTL fits, though the extension does not mandate it and any shared store with expiry works.